Missing days in a timeseries, rolling averages and log scales are pitfalls that the graphing skill of the claude-tag-data-viz plugin (anthropics/claude-tag-plugins) calls gotchas. It offers one small helper for each, with the instruction "Use them only when they fit." Filling gaps with zero, for example, should be skipped when the gaps come from sparse sampling and not from an absence of events. The three helpers belong to the skill's chartkit module:

```python
zero_fill_days(pairs)
rolling_mean(values, w)
log_floor(values)
```